**Q: New to Azure-side tooling, sorry. In Microsoft Foundry, is the thing I send a model ID or a deployment name? They look identical in my setup.**

You send the deployment name. The two look alike because Foundry deployments of Claude default to the Claude API model ID, or to the alias when the model has one. A default deployment of Claude Haiku 5.5, for example, is named `claude-haiku-5-5`, the same string you would use on the Claude API. If a deployment carries some other name, that name is what belongs in your request.